An API key embedded in a released app can be extracted by anyone, so an Apple-platform app calling Claude should use a key only while it is under development. Before release, two routes exist. Teams that operate their own back end can relay requests through it with `.proxied`, and teams that want no back end can use `.appAttest`. These two, along with the development-only `.apiKey`, are the values passed to the `auth:` parameter of `ClaudeLanguageModel` in Claude for Foundation Models, a Swift package currently in beta.

```swift
ClaudeLanguageModel(
  name: .sonnet5,
  auth: .appAttest(clientID: "clid_...")
)
```